**Configured bash path ignored by Claude Code on Windows**

Suppose you pointed Claude Code at an existing file and it still auto-detects Git Bash. Check the file's name first. From v2.1.219, Claude Code takes just four names: `bash.exe`, `sh.exe`, `bash`, and `sh`. A file called anything else, such as Git for Windows' `git-bash.exe` launcher, is rejected, and so is a nonexistent path. In either situation Claude Code falls back to its usual search and writes a warning, which running with `--debug` reveals. The variable subject to this check is `CLAUDE_CODE_GIT_BASH_PATH`.